**Q: A colleague says beta headers are gone for computer use. We run Claude Opus 4.6 and Claude Opus 4.5. Safe to delete ours?**

No, keep it. Your colleague is right about `computer_toolset_20260801`, which needs no beta header, but neither of your models can use that toolset. Claude Opus 4.5, Claude Opus 4.6, Claude Opus 4.7 and Claude Sonnet 4.6 support the computer use tool only through the earlier `computer_20251124` version, and that version requires a beta header. The headers listed for the computer use tool are `computer-use-2025-11-24` and `computer-use-2025-01-24`. You can drop the header once you move to a model that accepts the toolset, such as Claude Opus 5.5 on the Claude API, and migrate your integration to it.